**I pay for Max, so why is Claude Code telling me `Credit balance is too low`? I assumed my plan always gets used.**

It doesn't always. An approved `ANTHROPIC_API_KEY` in your environment routes requests through that key instead of your subscription. If you have a Pro, Max, Ultra, Team, or Enterprise plan and see this error, work through these steps:

1. Run `/status` in Claude Code and check the `API key` row.
2. Unset `ANTHROPIC_API_KEY` in the current shell.
3. Remove it from your shell profile.
4. Relaunch `claude`.
5. Run `/login` if you haven't signed in with your subscription yet.